The runbook at a solar panel installer says "refresh the certificate whenever someone remembers." It covers the containers that let claude.ai reach the company's site-survey server, and the engineer wants the chore off human hands.

An MCP tunnel in Claude Enterprise on Docker Compose needs its renewal command scheduled to run daily. The proxy's server certificate lasts 90 days, and `setup renew-cert` renews it when 30 days or less remain. Schedule it as a user with access to Docker, for example with this cron entry:

```bash
0 4 * * * cd /path/to/mcp-tunnel && docker compose run --rm -T setup renew-cert --output=dir:/data --renew-before=720h
```

Run the command once by hand first, and set up an alert for when the scheduled job fails. Skip the schedule only if the deployment uses your own server certificate. That option runs no setup component and no renewal job, so you renew the certificate yourself before it expires.